A support lead disliked one of Claude's answers in a Slack thread about refund wording and clicked the thumbs-down button under it. Colleagues kept posting in the thread, and Claude, which had been answering follow-ups all morning, said nothing more. She suspects it broke.

Claude Tag is behaving as designed. Selecting the thumbs-down button under one of Claude's replies also mutes that thread. Normally, once Claude has joined a thread, every reply there reaches it without another mention, so the sudden silence is noticeable.

A muted thread comes back on with the unmute command, sent in the thread:

```text
@Claude !unmute
```

An @-mention that carries a request, such as asking Claude to try the refund wording again, turns it back on as well. Someone who does want Claude quiet in a thread can use the thumbs-down button as one way to mute it.